Sometimes a moving company's crew-scheduling agent learns about a piano within half a minute of the estimating agent noting it. Sometimes it takes far longer. The developer suspects a bug.

The variation is expected. Both agents run as self-hosted Claude Managed Agents (beta) sessions attached to one memory store, and each works on its own local copy. A change travels in two steps: the estimator's worker must sync to upload it, and the scheduler's worker must sync to download it. Workers sync after sandbox tool calls once the interval has elapsed, so the total wait has no fixed length.

Setting a shorter `memory_sync_interval` on the Python `EnvironmentWorker` (default 15 seconds, minimum 5) shrinks the period of stale memories. The price is additional requests to the memory store, and the delay still has no set duration.